**Version and beta headers for listing a Bundle's hosts**

Hannah manages a shared HTTP wrapper that her team uses for Claude API calls. A teammate wants to use it to read which hosts a Claude Tag Bundle allows or blocks, and Hannah has to decide which headers the wrapper should attach.

The call is List Bundle Domains, a beta endpoint. It accepts two optional headers: `anthropic-version`, which is a string, and `anthropic-beta`, which is an array of AnthropicBeta values. Anthropic's documented example request sends both of them with these values:

```
anthropic-version: 2026-10-21
anthropic-beta: experimental-claude-tag-2026-10-21
```

Hannah configures the wrapper to match that example for requests to `/v1/organizations/claude_tag/bundles/{bundle_id}/domains`. The same date, `2026-10-21`, appears in both values, once as the whole version string and once as the suffix after `experimental-claude-tag-`.